The `impl MCPClient` block in the Rust version of the Model Context Protocol (MCP) "Build an MCP client" tutorial contains the methods `request_model` (calls Claude), `chat_loop` (the terminal prompt) and `cleanup` (stops the session). The block closes right after `cleanup`. The entry point `main` and the function `convert_tools`, which describes MCP tools in the Messages API's shape, sit outside it.

```rust
impl MCPClient {
    async fn request_model(&self, messages: &[Message]) -> Result<Vec<Value>> { /* ... */ }
    async fn chat_loop(&mut self) -> Result<()> { /* ... */ }
    async fn cleanup(&mut self) -> Result<()> { /* ... */ }
}

#[tokio::main]
async fn main() -> Result<()> { /* ... */ }

fn convert_tools(tools: &[McpTool]) -> Vec<ToolDefinition> { /* ... */ }
```